**How does the Common Room watchlist skill know that one of my champions actually changed jobs?**

It reads the move from data. The watchlist skill, part of the partner-built Common Room plugin in the anthropics/knowledge-work-plugins repository, runs a contact query on `memberJobChangedAt` over the champion set and looks for moves in those results. The `previousCompany` field gives the company the person left, and `currentCompany` gives the one they joined. For each move, the skill has Claude keep the contact's name, the previous company, the new company and its domain, the new title, and `jobChangeDate`. A title is not treated as evidence: the skill tells Claude never to infer a move from a title alone.